**I'm giving my Managed Agents agent a payout tool. Is `auto` good enough, given it's recommended for most tools?**

Not for this one. In Claude Managed Agents (beta), any tool able to move money, whether for payments, withdrawals, transfers or payouts, should have a person approve every call. Set its permission policy to `always_ask`:

```python
"permission_policy": {"type": "always_ask"},
```

Avoid both alternatives here. `always_allow` lets calls through with no approval, and `auto` leaves the evaluation to the server, which can allow a call without a person seeing it. If the payout tool is a custom tool, your application is what executes it, so hold off on running a call until a person has approved it.